**Q: Total beginner here. I have an Anthropic API key and a terminal. What's a command I can paste to upload a file?**

Put your key in the `ANTHROPIC_API_KEY` environment variable, swap `/path/to/file` for your file's real location, and run:

```bash
curl https://api.anthropic.com/v1/files \
    -H 'Content-Type: multipart/form-data' \
    -H 'anthropic-version: 2026-10-21' \
    -H "Authorization: Bearer $ANTHROPIC_API_KEY" \
    -F 'file=@/path/to/file'
```

This calls the Claude API's Upload File method, one of the beta Files methods. Leave the `@` in front of the path, and keep double quotes around the `Authorization` header so your shell fills in the key. On success you get JSON metadata back, including an `id` like `file_011CNha8iCJcU1wXNR6q4V8w`.